To pull the repository code of `@anthropic-ai/sdk` into a project straight from GitHub, a developer points npm at the git address:

```sh
$ npm install git+ssh://git@github.com:anthropics/anthropic-sdk-typescript.git
```

This git install is one of two routes that the contributing guide gives for using the Anthropic SDK for TypeScript from source. The alternative is to clone anthropic-sdk-typescript and link to that local clone.